**Q: Do I need to know the exact name of the deal-team-summary skill for it to apply? My guess is that ordinary requests like "deal update" are what it's meant for.**

Your guess is right. The description of the deal-team-summary skill, part of the corporate-legal plugin in Anthropic's anthropics/claude-for-legal repository, lists everyday phrases as the occasions to use it: "brief the deal team", "what's the state of diligence", "summarize findings for [audience]" and "deal update". It is also meant to be used on the briefing cadence, the regular schedule for deal team briefings recorded in the plugin's `CLAUDE.md` practice profile. In each case the skill turns M&A diligence findings into a brief suited to whoever will read it.